**The `session_title` field in Claude Code `SessionStart` input**

`session_title` is an optional input field for Claude Code `SessionStart` hooks that holds the session's custom title when one has been set. Examples of setting one are `--name`, `/rename`, a hook's `sessionTitle` output, and the Agent SDK's `renameSession()`. An unnamed session may still have a generated title, but that does not count as custom and never shows up in this field. Hooks that emit `sessionTitle` can read `session_title` beforehand so they don't replace a title that already exists.